A craft brewery group runs a small web service that Anthropic calls to approve or refuse staff requests to Claude. Its developer planned to hide a password in the URL so that strangers couldn't pose as Anthropic.

That service is an AI security server for Inference hooks, a feature only Claude Enterprise organizations have, and the calls are already authenticated with the Standard Webhooks scheme. The `webhook-signature` header holds one or more values of the form `v1,<base64>`, separated by spaces. Each value is an HMAC-SHA256 over this string:

```
{webhook-id}.{webhook-timestamp}.{raw body bytes}
```

The first two parts come from the headers of the same names. The server computes the same HMAC with the organization's signing secret, splits the header on spaces, and compares its result with each value in constant time. One match is sufficient to accept the request.